**Q: I'm new to Claude Code and keep seeing the word "hooks." What are they, and what kind of job are they meant for?**

A hook is a command that runs automatically in response to a Claude Code event. That is the definition given in `hooks-patterns.md`, a reference file of the claude-automation-recommender skill in the claude-code-setup plugin. The same file calls hooks ideal for enforcement and for automation that should happen consistently.

Its own recommendations show both uses. Blocking edits to a `.env` file or a lock file is enforcement. Running a formatter, a type checker or related tests after an edit is automation that should happen consistently. Hook configurations go in `.claude/settings.json`.